A game studio's story-writing agent has long conversations, and its lead needs a budget before resending captured ones to see whether Claude Haiku 5.5 loses earlier reasoning. The test concerns preserved thinking, under which the Claude API verifies each replayed `thinking` block against the system prompt, tools and earlier messages.

Every request replayed against `/v1/messages` is billed. The estimate is the number of requests times their input size at current rates, and those rates should be fetched fresh instead of recalled from memory. The lead can approve the whole measurement budget once, before the first run.

Output needs to be only a small part of that spend. The verdict on each thinking block is decided before the first output token, so a full answer adds nothing to the test. For that reason the replay script `drop_block_probe.py` caps `max_tokens` at 16 by default.